**Everything my app handles is a sublease, and I know exactly which fields matter. Should I stick with a generic legal summary prompt for Claude?**

A tailored prompt suits you better. The Claude Cookbook guide "Summarization with Claude" (August 2024) calls this domain-specific guided summarization: you take a guided prompt, meaning one that lists what the summary must cover, and rewrite it for a single document type. For a sublease agreement, that points Claude at the legal terms and concepts that count most for subleases, such as the sublessor and sublessee, rent and security deposit, and landlord's consent.

The technique is most relevant in your situation, a specific use case where the values to extract are already known. The general guided prompt, by contrast, can be handed a document of any type.